**Which effort applies when the agent specifies none?**

On a self-hosted Claude Managed Agents server, such a session uses the model's `effort_default`, a field of its entry in the catalog setting `models.settings`. The value has to be among the model's `effort_levels`, chosen from five names: `low`, `medium`, `high`, `xhigh`, `max`. Whether the model accepts effort in the first place is declared by `effort_supported`. Setting that to `true` makes `effort_default` mandatory where no built-in default exists, and `effort_levels` mandatory where no built-in levels exist.